The Claude API version, a value such as `2026-10-21`, is something every request to the Claude API is made against. Calls sent through the Anthropic C# SDK are included, whether they go through `client.Messages.Create` or another client method that calls the Claude API. For those calls, the installed SDK release settles the value. It is the API version that was current when the major version of the `Anthropic` NuGet package was released.